**Decision guide: does your network need work before upgrading self-hosted Claude Managed Agents?**

Start with two conditions. Are you upgrading from release 0.16.0 or earlier? Does traffic to or from your server cross a proxy, firewall, or model gateway? When both answers are yes, work through the questions below. Each one describes a way that requests involving the new release can fail.

| Question | If yes |
|---|---|
| Does a proxy or firewall have rules for `/cma-onprem/` paths? | Duplicate them for `/cma-server/`, the paths the new release calls. Retain the originals for old sandboxes and the console on your server. |
| Does a proxy add `cache_control` to model calls? | Disable that behavior. |
| Does a proxy filter requests to the Claude API? | Permit the `anthropic-beta` header and the `thinking.block_binding` field. |

The first row concerns traffic arriving at your server. The other two concern model calls leaving for your inference provider.

**What if the Claude API filter can't be changed?** You can adapt on the Claude Managed Agents side by turning off earlier thinking. Choose this when you can't allow the header and the field through the proxy.

**What if you need new dispatcher settings on Kubernetes?** The dispatcher manages sandboxes and must be stopped before its proxy or address changes. Once the new route is verified, write the settings into both releases' sandbox values files, apply them with the running release's chart, and clear any `.spec.replicas` conflict. Then start each environment's dispatcher, adjusting only the namespace, followed by your own workers and clients:

```bash
kubectl -n cma scale deployment cma-dispatcher --replicas=1
```